The Quick Diagnostic Workflow in the Zoom plugin's Zoom Apps SDK troubleshooting guide is a decision tree that begins with "App doesn't work?". Its last branch, "Works locally, fails after deploy?", asks three questions: whether the domain allowlist was updated, whether HTTPS is configured, and whether cookies use SameSite=None and Secure=true. The allowlist is managed in the Zoom Marketplace under Feature > Add Allow List.